**Q: My Claude Managed Agents workflow stops to ask a person for approval, which is fine at my desk, but nobody is typing in our CI pipeline. How can it run unattended and still exercise the disagreement path?**

Swap in a deterministic stand-in reviewer. The MongoDB Atlas fraud-review example in the Claude Cookbook uses an `AUTO_APPROVE` flag: when set, the stand-in concurs with the agent's recommendation, except on seeded override IDs, where it flips the verdict so that a differing human decision is visible. In Python:

```python
OVERRIDE_IDS = {"txn-review-struct"}

def resolve_human_decision(recommendation, *, auto_approve, override_ids, txn_id) -> str:
    opposite = "reject" if recommendation == "approve" else "approve"
    if auto_approve and txn_id in set(override_ids):
        return opposite
    return recommendation
```

Without the flag, the person is prompted inline to approve or reject each escalated transaction.